# Trusted-device events in the Compliance API activity feed

A trusted device is a device enrolled on a user's account that can be used to confirm the user's identity for sensitive actions. The Compliance API's activity feed, `GET /v1/compliance/activities`, follows such a device through three activity types.

**Enrollment.** A `trusted_device_enrolled` activity marks the moment a device becomes trusted. It names the device in `trusted_device_id`, an identifier of the form "tdev_...", and adds two descriptive fields. The `enrollment_method` field says how the user confirmed their identity during enrollment: `"oauth"`, `"session"` or `"unspecified"`. The `platform` field gives the kind of client that sent the enrollment request, and takes one of seven values: `"android"`, `"claude_in_slack"`, `"desktop_app"`, `"ios"`, `"unspecified"`, `"web_claude_ai"` or `"web_console"`.

**Rotation.** When the device's identity-verification credential moves to a new key, the feed records `trusted_device_credential_rotated`. Here too `trusted_device_id` points to the device concerned.

**Removal.** A `trusted_device_revoked` activity means that a trusted device was removed from the account. Its `reason` explains why trust ended: `"org_member_removed"`, `"superseded"`, `"unspecified"` or `"user_revoked"`.

Removal comes in two shapes. If one device was removed, `trusted_device_id` is set and `revoked_count` is absent. If a security action removed all of the user's trusted devices at once, `revoked_count` holds the number of devices removed and `trusted_device_id` is absent. A reader who matches enrollments to removals by device identifier will therefore find no match for devices removed in such a bulk action.